**If Claude tells me my retirement plan has a certain chance of success, is that number fixed? What else is in the report?**

The number isn't fixed. A retirement analysis from Claude Opus 5.5 can include Monte Carlo results, which are probability estimates across modeled scenarios, and those results shift meaningfully when the underlying assumptions change. They can cover an estimated success rate, the median portfolio at key ages and the 10th-percentile downside.

The report can also contain a financial snapshot, the strategies with the largest modeled impact, and vulnerabilities such as sequence-of-returns risk, where a bear market early in retirement hurts far more than the same downturn a decade later. Review strategies with a qualified financial professional before acting.